A new contributor to the anthropics/healthcare repository is mapping which parts of the Claude for Healthcare plugin depend on the shared document-to-text code, and how each one reaches it.

That shared code is the doc-extract skill, and skills use it in two ways. The contracts skill, which answers questions across a corpus of contract documents, imports its functions:

```ts
import { extract, resolveLit } from "../doc-extract/scripts/extract";
```

Its ingest caching stays on the contracts side, which fits doc-extract's rule that it writes nothing to disk and that callers own any caching. Other skills, such as fhir, invoke `scripts/extract.ts` directly:

```bash
bun <this skill dir>/scripts/extract.ts <input-file> [--content-type <mime>]
```

The contributor's map therefore shows an import for contracts and a direct script invocation for fhir.